Two identifiers meet when a PHP backend sets up credential storage for one of its users in Claude Managed Agents (beta). One is the backend's own user ID, for example `usr_abc123`. The other is the ID that the platform returns for the new vault (the MCP server credential store), which reads like "vlt_01ABC..." and is available as `$vault->id`. The link between them is made at creation: give `$client->beta->vaults->create` the array `['external_user_id' => 'usr_abc123']` through its `metadata` argument.